**Three steps that some app owners never meet**

Most developers who open a Linked billing app to customers prove a domain and wait for Anthropic's review, and an edit such as a changed redirect URI on the live app sends it to review again. One group of organizations in this Claude Platform OAuth beta avoids all of it: their apps publish unreviewed, publish without domain proof or a homepage, and accept live edits with no domain check, confirmation, or review. They still start in testing and still set up client authentication first. These are the organizations on invoiced billing, which Anthropic invoices for API usage.